A game studio has Claude read player bug reports and mark the ones that describe a crash. The developer has labeled test reports as crash (positive) or not crash (negative) and wants to know which numbers the eval script should print.

A classification eval of a Claude app reports five separate metrics:

- **Precision**, on the positives: the share of reports marked as crashes that truly are crashes.
- **Recall**, on the positives: the share of true crash reports that were marked.
- **Specificity**, on the negatives: the share of non-crash reports correctly left unmarked.
- **False-positive rate**: the share of non-crash reports marked by mistake.
- **Overall accuracy**: the share of all reports classified correctly.

These come from the confusion matrix, the natural metric family for classification. Each gets its own column in the report, because one blended number hides how the errors are distributed.